**An in-app deprecation warning in Claude Desktop from November 17, 2026**

Users of Claude Desktop see an in-app warning from November 17, 2026 when their managed configuration still sets one of three deprecated keys. A second date follows: from 12:00 PM PT on December 17, 2026, v4.16336.0 and later stop honoring those keys, although older releases keep reading them. The deprecation came with v4.16336.0 on 2026-11-03, which also dropped them from the policy templates. Administrators should use `desktopHome` instead of the three, which are `coworkTabEnabled`, `chatTabEnabled` and `chatAdvancedFileAnalysisEnabled`.